# Briefing: Matching Zoom Webhook Events to Their Uses

**Subject.** The webhooks skill of the partner-built Zoom plugin, found in Anthropic's knowledge-work-plugins GitHub repository, includes a reference on event subscriptions. A subscription causes Zoom to send real-time notifications to your endpoint. The reference gives four uses: tracking meetings in real time (starts, ends and participant changes), automating recording processing pipelines, managing the user lifecycle, and skill chaining, which pairs REST API calls with event-driven workflows. This briefing covers three of its event categories.

**Recordings.** A processing pipeline has eight events to draw on. Four concern the cloud recording while it is being made: `recording.started`, `recording.paused`, `recording.resumed` and `recording.stopped`, the last of which the plugin describes as paused/stopped. `recording.completed` reports a recording that is processed and available. Three concern removal: `recording.trashed` for a move to trash, `recording.recovered` for a restore from trash, and `recording.deleted` for permanent deletion.

**Users.** Lifecycle management rests on five events.

| Event | Trigger |
|---|---|
| `user.created` | New user added |
| `user.updated` | User details changed |
| `user.deleted` | User removed |
| `user.deactivated` | User deactivated |
| `user.activated` | User activated |

Removal and deactivation are separate events, so an integration that cares about both subscribes to `user.deleted` and `user.deactivated`.

**Webinars.** The plugin lists webinar events in a category apart from meeting events. Scheduling produces `webinar.created`, the start and finish produce `webinar.started` and `webinar.ended`, and a new registration produces `webinar.registration_created`.